The agents-md mod is a plugin built into Claude Code that reads `AGENTS.md` files the way Claude Code reads `CLAUDE.md`. Like every mod, it keeps its behaviour in a hooks module, which attaches functions to the engine's events. It hooks four of them: `session.start`, `prompt.context`, `agent.spawn` when `fork: true`, and `tool.call` when the tool is `Read`. What the hooks do depends on the plugin's one option, `instructionFiles`.